Tomasz, a backend developer at a logistics firm, is debugging failed calls to a shipment API. His idea is to have Claude, in a Slack thread, fetch a token from the company's OAuth 2.0 server by hand so he can watch the request happen.

Claude can't do that. With a Claude Tag authorization server connection, the token exchange, in which a short-lived identity token is swapped for one of the firm's access tokens, takes place in Agent Proxy, outside Claude's sandbox. Agent Proxy holds each access token only until it expires and attaches it as an `Authorization: Bearer` header to Claude's requests to the allowed hosts. To see the exchange, Tomasz should ask Claude for an ordinary API call and then read the authorization server's own logs for the JWT bearer grant it received.